For reporting on contract data, Claude can run analytics queries against the contracts a user holds, and it can also query legal intake requests and tasks. These two abilities appear in a Claude marketplace listing for a contract plugin, and they apply once the user has connected Claude through that plugin, which is SpotDraft.